Consider a TypeScript service that sends an end user's ID as OpenTelemetry baggage through the Anthropic SDK and finds the ID absent from its Claude API spans. That service needs two registrations: a context manager and the propagator that writes baggage. Other languages need only the propagator, and C# is exempt from that step. The value can also be the cause, because an ID containing an email address is dropped. A HIPAA or FERPA data-handling restriction with Anthropic likewise means the API leaves `user.id` unset. The component to register is the W3C baggage propagator.